**Font size as hierarchy in the Pitch Agent pitch-deck skill**

The formatting standards of the pitch-deck skill, part of the Pitch Agent plugin in Anthropic's `anthropics/financial-services` GitHub repository, use font size in two ways. It is varied to rank information, and it is held equal among boxes of the same rank.

The first use appears in the guidance on key metrics such as TAM (total addressable market), CAGR (compound annual growth rate) and projections. The standards suggest considering showing the relationships between such values rather than listing them statically. Size hierarchy is one of three techniques offered: primary metrics get a larger font and labels a smaller one. The other two are visual flow indicators, meaning arrows, chevrons or connectors that show progression, and spatial arrangement that positions elements to show logical flow.

The second use is cross-box consistency, under which all text boxes at one hierarchy level should have identical font sizes. The standards pair "Segments Included" content with "Segments Excluded" content, "Definition" content with "Scope Rationale" content, and left column bullets with right column bullets. Label boxes all match one another, as do section headers. Sub-bullets and secondary text may be set smaller than primary bullets, provided this is done consistently in every box.

A four-step verification process checks the rule. One identifies the text boxes at the same level, checks the font size of each, and adjusts all to match if any box differs. The default is the larger size if the content fits; otherwise the smaller size is applied consistently.